Midway through the term, a supervising professor in a criminal defense clinic notices that the AI's outputs keep relying on a default that differs from how her clinic works. She wants to fix it once instead of correcting each draft.

In the legal-clinic plugin of Anthropic's claude-for-legal repository, such positions belong in the practice profile, a file stored here:

```
~/.claude/plugins/config/claude-for-legal/legal-clinic/CLAUDE.md
```

The README says that this profile isn't static and improves as the plugin is used. The plugin's skills tell her when an output used a default that she should tune. She can then update the profile in any of three ways: re-run setup, edit the file directly, or tell a skill to record a new position. The path is version-independent, so the configuration survives plugin updates.